**I assumed retention mode `none` on Amazon Bedrock just quietly disables storage. Why am I told to check models first?**

Because `none` works by blocking. With that mode set, Amazon Bedrock refuses any model that would store requests or responses, so a model you depend on could stop being usable. That's why the zero data retention (ZDR) setup has you check your models before changing the mode, in each region and only in accounts that have ZDR.

Two cases need your Anthropic account team. If the account or project serves Claude Fable, leave the mode unchanged and contact them, since `none` can block Claude Fable. If the account or a project was set up for Enterprise Frontier Safeguards, ask them before you change its mode.